Claude Code's self-hosted Agent Proxy should be stopped during any period when its Kubernetes pod has no network limits. The proxy, which self-hosted runners register through, therefore goes down before those limits are deleted and comes back up only once corrected limits are applied. In practice the sequence has four parts: stop the proxy, remove the NetworkPolicy, apply a fixed NetworkPolicy, and then start the proxy.